**We archived our leaked research preview MCP tunnel. Can we just set up another?**

*After a leak, our Claude Enterprise Owner archived the research preview MCP tunnel in claude.ai. Its page never had a banner, only a **Tunnel token** whose value we could show. I'd like to build a replacement today.*

One request comes first. A page showing a **Tunnel token** in place of a banner or **Beta token** means your organization doesn't have access to MCP tunnels, and you need that access to set up a new tunnel. The response already requires contacting your Anthropic account team after archiving, so ask them for access to MCP tunnels in that same contact. Since archiving is permanent, the old tunnel can't be brought back in the meantime.